The Ctrl+R history picker in Claude Code searches earlier prompts. Version 2.1.129 changed its default scope to all prompts across all projects, which matches how it behaved before 2.1.124. Pressing Ctrl+S narrows the search to the current project or session when the full history is more than the user wants.